Every morning a logistics firm's automated attendee joins the dispatch call, and its engineer wants it connected to the call's sound but silent from the first moment, so dispatchers never hear from it.

The advanced bot example in the Zoom plugin's Windows Meeting SDK guide (a partner-built plugin in Anthropic's knowledge-work-plugins repository) auto-mutes on join in four calls:

```cpp
IMeetingAudioController* audioCtrl = meetingService->GetMeetingAudioController();
audioCtrl->SetEvent(new AudioEventListener());
audioCtrl->JoinVoip();
audioCtrl->MuteAudio(0, true);
```

The first line fetches `IMeetingAudioController`, the object that handles audio features. The second registers a listener, a class whose methods the SDK calls when audio events occur. `JoinVoip()` then joins VoIP audio, and `MuteAudio(0, true)` mutes the bot itself, because the guide notes that a user ID of 0 often means "self". The engineer keeps this same order in his setup code: get the controller, register, join, mute.